**Q: What do I have to say to Claude Code to get the TRES cost basis skill to kick in? I'm new to this and don't know if there's a magic command.**

A: Ordinary questions are meant to be enough. The tres-cost-basis skill in the TRES Finance plugin is written to trigger whenever you ask about cost basis, realized or unrealized gains and losses, COGS, inventory lots or tax lots. Reevaluation, impairment, fiat value overrides and spec-ID rules count too, as do financial issues such as a negative balance or missing fiat, and anything else about how your crypto assets are costed. Its listed example phrases include "calculate cost basis", "change strategy to LIFO", "show me financial issues" and "create a reevaluation", and similar wording is also intended to trigger it.